`otlpDesktopLogLevel` is the Claude Desktop log level setting that affects whether an OpenTelemetry collector receives the two EDR (endpoint detection and response) install events, `lam_vm_edr_extension_install_completed` and `lam_vm_edr_extension_install_failed`. Both are delivered at every level except `off`, and that includes the default level, `error`. Versions before Claude Desktop 5.1231.0 behave differently: on those, the completed event needs the level `info` or `debug`.